**`aks.networkPolicy` values and what each allows**

`aks.networkPolicy` accepts `cilium`, `calico` or `azure`, matching the network policy engine of the Azure Kubernetes Service (AKS) cluster that runs self-hosted Claude Managed Agents. The engine limits the choice of `egress.mode`, the setting for what sandboxes can reach. With `calico` or `azure`, keep `egress.mode: publicInternet`. Only `cilium` supports the `closed` and `gateway` modes, and those also require LocalDNS (the node DNS proxy) to be off, along with extra setup described in the release archive's documentation.